Effort sweeps on the Claude Platform follow a short recipe. Take a sample of your own traffic, choose two or three levels of the effort parameter (the setting for thinking, tool calling and self-verification), and give every level its own session. Separate sessions matter because a mid-session change to top-level effort invalidates the prompt cache and distorts the cost comparison. Run the sweep before you add a second model: the resulting curve of score against cost is the baseline that any multimodel strategy has to beat.